# Questions and answers for updating a beta Claude Messages API integration

**Our requests to `POST /v1/messages` set `output_format`. Should we keep it?**
No. `output_format`, the schema that specifies Claude's output format for structured outputs, is deprecated and is due for removal in a future release. Use `output_config.format` instead.

**We constrain answers by writing the start of the reply. Does that work on every model?**
It does not. The technique is prefill: `messages` ends with an `assistant` turn, and the response `content` picks up directly from it.

```json
[
  {"role": "user", "content": "What's the Greek name for Sun? (A) Sol (B) Helios (C) Sun"},
  {"role": "assistant", "content": "The best answer is ("}
]
```

A model that supports prefill might answer `[{"type": "text", "text": "B)"}]`. A model without prefill support returns a 400 error.

**Which toolsets and helper tools can go in the `tools` array?**
The toolsets are the browser toolset (`BetaBrowserToolset20260801`), the computer toolset (`BetaComputerToolset20260801`) and the MCP toolset (`BetaMCPToolset`). The array also takes the advisor tool (`BetaAdvisorTool20260301`), the wait tool (`BetaWaitTool20261101`), and tool search as either `BetaToolSearchToolBM25_20251119` (BM25) or `BetaToolSearchToolRegex20251119` (regex).

**Our citation renderer only knows `page_location`. Is that enough?**
Only for PDFs, since the citation type in a `text` block depends on the kind of document cited. `char_location` comes from plain text, and `content_block_location` comes from a content document. Web search results and search results have citation types of their own. The `citations` field may also be null, so the renderer needs a branch for that.